**Share of Cowork sessions that touch a connector**

*For a quarterly review I want "percent of Cowork sessions using connector X," built on `distinct_session_connector_used_count` from Claude Enterprise Analytics API connector usage. Much of our Cowork work runs in the cloud. Any catch?*

Yes: the numerator can be well short. `distinct_session_connector_used_count` can leave out many cloud sessions, which are Cowork sessions hosted in Anthropic-managed environments instead of on the user's machine. This limitation holds on any date, so choosing a later quarter doesn't remove it. It also holds in both places where the field appears, `cowork_metrics` and `chat_cowork_unified_metrics.sessions`. With heavy cloud use, your percentage can come out lower than the real share, and the review should say so if you include the figure.